**Removing install instructions from the prompt**

A fantasy-football app asks an agent to train small prediction models and serve them from a tiny web server. The prompt opens with a paragraph telling the agent to install four libraries first, and the developer wants that paragraph gone.

Cloud environments in Claude Managed Agents (beta, header `managed-agents-2026-04-01`) define the agent's sandbox, and their `config` accepts a `packages` field. Whatever it lists is installed into the sandbox before the agent uses it. In the Python SDK:

```python
environment = client.beta.environments.create(
    name="match-predictor",
    config={
        "type": "cloud",
        "packages": {
            "pip": ["pandas", "numpy", "scikit-learn"],
            "npm": ["express"],
        },
        "networking": {"type": "limited", "allow_package_managers": True},
    },
)
```

The last setting is required here. When networking is `limited` and `packages` is present, `allow_package_managers` must be `true`, or the API refuses the request with a 400 error.